**Anatomy of the math teacher plan**

For a math lesson, the `k12-lesson-differentiation` skill (repository anthropics/k12-teacher-skills) specifies a teacher-facing document with the identifier `id: teacher_plan`. It is limited to 3 pages, which in practice means about 1,200 words rendered.

A header opens the plan. It gives the standard verbatim, the grade, the duration, the curriculum (IM for Illustrative Mathematics, or General) and the learner needs. Nine sections follow in a fixed order:

```markdown
## Learning Objective
## Differentiation Overview
## Tier Design
## Formative Check
## Anchor Activity
## Flexible Grouping
## Why this works (1)
## Why this works (2)
## Next Steps
```

Each `##` heading becomes one entry in the document's `sections`, and the body under it becomes that entry's blocks. The standard, the misconceptions and the exit ticket use `from_shared` blocks, while the bold fields use `labeled` blocks.

The first two sections anchor the plan to standards. The learning objective is carried over from the source lesson and is identical for every tier. The Differentiation Overview is a single paragraph of no more than 3 sentences covering the approach, the prerequisite standard and the forward (later) standard, each standard named by its code and a short gist. Full standard text is never pasted there. The preferred reference is a state standard returned by the Learning Commons Knowledge Graph, when the state is known and the graph has it; the alternatives are a CCSS proxy referenced in a footnote or a concept-level fallback.

If a draft runs long, the tier sections and the overview are tightened before the closers, which are Flexible Grouping, Why this works and Next Steps. Both "Why this works" sections are required and may not be removed to save space.